A developer named Priya has been asked to pull Semrush data into an internal dashboard. Her first concern is working out how much her company may use, what its access covers and which lookups to make, and she wants that settled before a single call goes out.

The `semrush-api-budget-review` skill fits that stage. It is part of Semrush Skills - Automations.app, a plugin in the Claude marketplace for planning Semrush SEO (search engine optimization) workflows. The skill plans a review of four things: Semrush API quota, entitlement, licensing, and read-only queries.

Its listing carries a limit that matters to Priya: the skill does this planning without executing requests. What it produces is a plan for the review, with no requests run against the Semrush API. It corresponds to the plugin's API cost review area.